A wealth adviser wants to judge whether the people running a company can be trusted to deliver, and he wonders how much a research write-up will tell him about them. In Task 1 (Company Research) of the initiating-coverage skill, part of Anthropic's financial-services repository, the output template lays out the Management Team section like this:

```
[Name], [Title]
[300-400 word bio]

[Repeat for 3-4 key executives]

[Governance section]
```

Each of 3-4 key executives gets a biography of 300-400 words under a line giving name and title. A governance section comes after the bios. The skill's quality standards require each bio to include current role, prior experience, key accomplishments and education, with enough detail to assess track record and capabilities. The whole section targets 1,000-1,400 words.